Most users of a travel-itinerary chat on Claude Fable 5.1 reply within a minute, but a few step away to check with family. The developer wants a number that says when those occasional delays justify paying more to keep the prompt stored longer.

The choice is between the two prompt-cache durations on the Claude API. The 5-minute cache is cheaper to write, and the 1-hour cache survives longer gaps. In Anthropic's triage measurement on Claude Fable 5.1, the two broke even at 3.1% of turns paused. With no pauses, a 20-issue session cost $2.42 on the 5-minute cache and $3.09 on the 1-hour cache; with 10% of turns paused 6 minutes, the figures were $4.50 and $2.96.

The developer can count how many gaps between requests outlast five minutes and compare that share with 3.1%, a figure measured on one job and model.